Staff roles and system group membership are named in the tools `action__ADD_STAFF_ROLE` and `action__ADD_SYSTEM_GROUP_MEMBERSHIP`. Two further tools about people and access sit in the same list: `action__ACCESS_USER_REVIEW_ACTION` and `action__ADD_MANUAL_BG_CHECK`. That list is the tool list of the Sprinto plugin in the Claude marketplace, whose description includes people among the areas that authorized organization users can manage with its help.